Some failed Workload Identity Federation (WIF) exchanges never show up in the Claude Console authentication history, yet their response message says exactly what went wrong. These are requests stopped before Anthropic has confirmed which organization the federation rule belongs to. A body that lacks a required field falls in this group, as does an ill-formed `fdrl_` value in `federation_rule_id`. So does a `workspace_id` that is not `default` and not a valid-looking `wrkspc_...` ID. For all of them, `POST /v1/oauth/token` replies with status 400 and the error type `invalid_request_error`.